**How to handle the judge and the finish line with the Claude Code Migration Kit**

In Anthropic's Claude Code Migration Kit, a judge (also called a referee) decides whether ported code matches the original. The kit's RUN-NOTES.md shapes the steps below.

1. **Build the judge before Step 1.** `prompts/00b-judge-setup.md` exists for this purpose. Each of the kit's three test runs built its judge inside Step 6, which is the late-judge failure that 00b is meant to prevent. In Run 1, the Python → TypeScript port, the parity referee shipped with two comparator bugs and reported 12/12 divergences, all false, before its verdicts could be trusted.

2. **Follow the prompt's sequence.** Categorize the tests, rewrite them for portability under adversarial review, then validate against the original code and also against deliberately broken code.

3. **Debug what it produces.** The run notes say that no run has yet exercised 00b. It was reconstructed from the method stated in Anthropic's blog post together with the Run 1 lesson, and its "validate against broken code" step is new to the kit and has never been run. Until a future run dogfoods it, its output counts as a draft.

4. **Close Step 6 at its done-gate.** Run 2, the C → Rust port on 2026-06-11, revealed that Step 6 had no defined done-gate, a condition for calling it finished. The kit has since defined one.

5. **Process BUG(port) markers after parity.** These markers tag upstream defects that the port reproduces on purpose and fixes only once parity is reached. Run 2 found no process for that later stage, so the kit added `prompts/06-post-parity.md`.